Setting up a new laptop, Lucía can't recall the exact option for limiting how many phone-started Claude Code sessions may run. She hasn't signed in yet and would like to check without opening a browser.

The command for Remote Control server mode, which serves local Claude Code sessions to claude.ai/code and the Claude app, can list its own options:

```bash
claude remote-control --help
```

This prints the `remote-control` flags in the terminal, where she can look for the one she wants, `--capacity`. The version matters in her situation. Before Claude Code v2.1.302, the command returned an error instead of the flags when there was no eligible sign-in.

Actually starting the server still requires an eligible login. She runs `claude`, uses `/login` to sign in through claude.ai, and needs a Pro, Max, Ultra, Team, or Enterprise plan.